The versioning scheme of the Anthropic Terraform provider is Semantic Versioning 2.0.0, followed generally rather than strictly. One exception deserves attention when you upgrade: some backward-incompatible changes can ship in a minor version. A minor-version bump therefore carries no guarantee that an existing configuration keeps working. The provider is also in beta, so its resource types and arguments can change in ways that need configuration updates.